**Q: Our services are written in Go and Rust. Am I right that Firetiger's Claude Code plugin can add OpenTelemetry instrumentation to both?**

Yes. The Firetiger plugin's `/firetiger:instrument` command adds OpenTelemetry instrumentation to projects in Go and Rust, and it also supports Node.js and Python, for four named options in total. The command works from framework-specific templates, and it includes automatic credential management. Run it in Claude Code like this:

```
/firetiger:instrument
```

Instrumentation is also one of the steps in `/firetiger:setup`, the plugin's guided onboarding flow, whereas `/firetiger:instrument` is the command dedicated to that job.